With time for only one process change this quarter, a transformation lead at a manufacturer asks whether she has to begin at planning and work forward in order. She doesn't, according to Anthropic's AI-native SDLC playbook, a guide to the software development lifecycle (SDLC). Its core is a set of modular "plays" grouped into six non-linear stages: Plan, Design, Build, Test, Deploy and Maintain. Each play covers what changes, getting started, concrete implementation steps, governance considerations and how to measure whether it worked. Each also names its dependencies under "Prerequisites", which a dependency graph illustrates, so the order of adoption is not the same as the stage order. She can start with any play that depends on no other. For any other play, she adopts its prerequisite plays first. Organizations may prioritize different stages at different times.